A developer building a live interface for a Claude Managed Agents session can show the assistant's words as they are generated, but cannot get incremental previews of tool use, tool results or MCP results. Each connection also sees preview text from a single thread, the one it reads, so following several threads of a multiagent session takes a stream connection for each. These are the one-thread, text-only limits of event deltas, the beta previewing feature turned on with the `event_deltas[]` query parameter.